Shift+Tab is the Claude Code shortcut for changing modes, and it can be pressed at any time. It cycles in this order: Auto → Manual → Accept edits → Plan. Auto is the default for new terminal and VS Code sessions and works without routine prompts, while Manual has Claude ask before changing a file or running most commands. From Auto, a single press therefore reaches Manual.